**Q: Is paying for fast mode the only way to shorten the time Claude spends writing output?**

No. Fast mode (the `speed` field on a Claude API request) is the paid route, but producing fewer output tokens shortens the same part of the wait and adds no cost. You can get there by specifying an output shape, or by lowering the effort level, the setting for how many tokens the model spends. Neither is exempt from testing: a shape can cut needed content and lower effort trades away some capability, so both need your eval as much as fast mode does. Measure what these changes give on their own and show that figure beside the fast mode result.